Choosing a worker command for self-hosted Claude Managed Agents (beta) depends on what the process should do. If it should take work items off the environment's queue and execute the sessions in its own process, use `ant beta:worker poll`. If it should take items off the queue but pass each one to a script of yours, keep that command and add `--on-work`. If it is the entrypoint of a sandbox that exists for a single session, and should exit after that claimed session, use `ant beta:worker run`.